**Q: Our app calls the Claude API in a bunch of places and it feels sluggish, but honestly nobody on the team knows which part is holding things up. I'm also nervous that speeding it up will make the answers worse. Can any tooling help with both?**

Open Claude Code and run `/claude-api latency-optimize`, a command provided by the Claude API skill. It addresses both worries. For the first, it measures where your application spends time waiting for the Claude API. For the second, it tests changes that reduce the wait without lowering the quality of the output. Get your prompts working well before you start: cutting latency prematurely might keep you from finding out what top performance looks like.